**Our Playwright suite has gotten messy, and some tests pass one day and fail the next. A colleague told me there's a plugin in the Claude marketplace that lets an agent run them and spot the bad ones. Is that right?**

Yes. The plugin is called Endform, and it is listed at claude.com/marketplace/plugins/endform. It lets your agent run your Playwright tests on Endform, a service that executes an existing Playwright suite in parallel. According to the listing, the agent can then find three kinds of problem tests: failing tests, flaky tests and slow tests. The ones you describe, which pass on some runs and fail on others, are the flaky kind, so they fall within what the plugin is meant to find.